A voice kiosk in a museum streams answers from Claude Sonnet 4.6 with adaptive thinking on, and its code throws away all reasoning text before speaking. The request can skip that text altogether. In the Claude Messages API, `thinking.display` sets which text thinking blocks hold, and the value `"omitted"` leaves them empty:

```json
{"thinking": {"type": "adaptive", "display": "omitted"}}
```

Both kinds of thinking block, reasoning blocks and progress update blocks, come back empty. A stream sends no thinking text, so the answer starts sooner, which shortens the silence at the kiosk. No beta header is required.

Claude Sonnet 4.6 defaults to `"summarized"`, so the kiosk has to set `"omitted"` explicitly. The setting does not turn thinking off, and it doesn't change what Claude generates or what is billed.